Model IDs leaving an auto-parts retailer's server all begin with `us.anthropic.`, yet its fitment-lookup agents name plain Claude API IDs. The retailer's AWS team would rather use the `global.anthropic.` family for most calls.

The prefix is the default on Amazon Bedrock. A self-hosted Claude Managed Agents server puts `us.anthropic.` before each model ID, which names a cross-region inference profile. Setting `inference.model_id_prefix` selects another family of profiles, and `inference.model_id_overrides` maps an individual Claude API ID to the ID in the account:

```yaml
inference:
  provider: bedrock
  region: us-east-1
  model_id_prefix: global.anthropic.
  model_id_overrides:
    claude-opus-5-6: us.anthropic.claude-opus-5-6
```

Both IDs in an override must name the same model, because the server builds each request for the model that the agent names. The agent definitions keep their Claude API IDs, and the servers need a restart after the settings file changes.